# cURL or `ant`: two ways to add a `wag` credential

A `wag` credential is the vault entry that lets an agent on self-hosted Claude Managed Agents use a workload authorization grant (beta), under which the server gets an OAuth access token for the agent. The HTTP API and the `ant` CLI can both create it.

| | HTTP API | `ant` CLI |
|---|---|---|
| Call | `POST $ANTHROPIC_BASE_URL/v1/vaults/{vault_id}/credentials` | `ant beta:vaults:credentials create` |
| Betas | `anthropic-beta` header | `--beta` flag |
| `auth` object | JSON body | `--auth` flag |

Over HTTP, the request carries `anthropic-version: 2026-10-21`, `anthropic-beta: managed-agents-2026-04-01,self-hosted-2026-12-01` and `x-api-key`, which becomes `Authorization: Bearer <token>` under single sign-on. The body looks like this:

```json
{"display_name": "Tickets", "auth": {"type": "wag", "mcp_server_url": "https://mcp.example.com/tickets", "scope": "tickets:read"}}
```

The CLI equivalent is:

```bash
ant beta:vaults:credentials create \
  --vault-id vlt_011CZkZDLs7fYzm3hXhGLUvx \
  --display-name Tickets \
  --beta managed-agents-2026-04-01,self-hosted-2026-12-01 \
  --auth '{type: wag, mcp_server_url: "https://mcp.example.com/tickets", scope: "tickets:read"}'
```

The CLI form has two traps. Some `ant` releases drop `scope` from standard input without an error, so `auth` belongs in the flag. Because `--beta` replaces the default beta, both betas must be listed. No other request in giving an agent access needs `self-hosted-2026-12-01`.

Whichever tool is used, read the response. If a scope or tenant that was sent comes back missing or `null`, delete the credential and add it again. The validation endpoint for OAuth credentials is no substitute for that check: it can't test a `wag` credential and answers with a `400` error.